`/claude-api migrate`, the subcommand of the `claude-api` Agent Skill that moves a codebase to a newer Claude model, covers prefill replacement. Prefill is the pattern in which a request supplies the start of the assistant message. The subcommand converts assistant-message prefill patterns to structured outputs, a Messages API feature, and it does so where that conversion is applicable.